**Handoff note: from the Console admin to the iOS developer**

Priya, the App Attest registration for our iOS trail-guide app is finished. App Attest lets genuine installations of the app call the Claude API directly from the device. Apps use it through the Claude for Foundation Models Swift package, which is in beta and requires the OS 27 betas.

*What I did.* Setup needs the admin role in our Claude Console organization, so this part fell to me. At `platform.claude.com/keys/app-integrations` I clicked **Create app integration** and filled in a name, a workspace, our Apple Developer Team ID and the bundle ID. The form accepts from one to 32 bundle IDs.

I picked the Mobile workspace from the **Workspace** dropdown. It pays for the app's usage, and the choice is fixed for the life of the integration. I confirmed first that Anthropic Human Review is on there, since App Attest doesn't work in a workspace where it is turned off.

*What is left for you.*

1. In Xcode, open **Signing & Capabilities** for the app target and add the **App Attest** capability.
2. Pass the client ID, which I copied from the integration's **Overview** tab, to the package's Swift configuration:

```swift
.appAttest(clientID: "clid_...")
```

3. Test on a real iPhone. Neither the Simulator nor hardware without a Secure Enclave can perform App Attest, so Simulator builds should authenticate with an API key.

*Finding the integration later.* The App integrations page shows integrations from every workspace in the organization. Read the **Workspace** column to see who owns each row, or set the **Workspace** filter to Mobile to see only ours.